1,000 impressions and 15 results per variant are the volumes an ad test needs to reach before a winner is declared. Once a winner is clear, the report should carry a lesson into the next round, for example leading with consequence rather than discount, instead of stopping at which variant came out ahead. The thresholds live in `diagnostics.md`, and the post-run review that uses them belongs to the ad-manager skill of Anthropic's Small Business plugin.